**Detection and confirmation in preserved thinking**

A `thinking` block from a Claude model with preserved thinking (Claude Mythos 5.2 or Sonnet 5.5, for example) stays valid only while the conversation before it is sent back unchanged. An edit to an earlier turn is a prefix break. Depending on `thinking.block_binding.prefix_mismatch_behavior`, the Messages API drops the later blocks (`"drop_block"`) or fails the request (`"error"`).

Finding breaks starts on the client side. Comparing each request with the next, as the script `prefix_diff.py` in Anthropic's preserved-thinking migration workflow does, needs nothing but the bodies your harness sent. The shape of the response cannot affect it, so it serves as the detector. The API's reports then confirm and explain what the diff found, and there are three of them, ranked by reliability.

First comes `input_transformations`, which is the contract. It sits at the top level of the response body beside `usage`. Once a request carries the `thinking-binding-controls-2026-08-01` beta header, every response from a thinking-capable model includes it: `[]` when no block was dropped and none failed, and one entry per affected block otherwise. Omit the beta header and the field disappears, leaving drops silent.

Second is a diagnosis header, `anthropic-thinking-prefix-mismatch`, found on some responses that report a drop or return the 400 in `error` mode. Anthropic has not published it, and it may change or stop without notice. Streamed responses can miss it. It is useful as a second check when present, and no code should depend on it.

Third is the text of the 400 in `error` mode, which states the diagnosis in prose.